**Q: Our Claude apps gateway has org, group, and user caps layered together. Can I see which cap each developer ended up with and what they've spent so far?**

Yes. Call the effective endpoint on the gateway's admin API, which is served once `gateway.yaml` has an `admin:` block:

```
GET /v1/organizations/spend_limits/effective
```

It returns Anthropic's `SpendSummary` schema. Each row covers one principal (a developer identity) for one period and holds the resolved cap, the period-to-date spend, and an `actor` object. The gateway's version has some specifics. `user_id` is the OpenID Connect (OIDC) `sub`, the stable user ID that your identity provider (IdP) assigns, and every row carries a `groups` array with the principal's last-seen IdP groups. Unless you filter with `user_ids[]`, only principals with recorded spend are listed.